Priya's newsroom tool summarizes articles with Claude. While debugging a single request, she wants two extra functions to run around it, and she needs to know where they land relative to the logger already on her client.

In the Anthropic Python SDK, such functions are middleware, and `client.with_middleware()` adds them. The method returns a copy of the client. In the copy, the client's own middleware comes first and the added middleware comes last. To add several, pass each as its own argument. In this example, `logging_middleware`, `first` and `second` are her own functions:

```python
client = Anthropic(middleware=[logging_middleware])

message = client.with_middleware(first, second).messages.create(
    model="claude-opus-5-6",
    max_tokens=1024,
    messages=[{"role": "user", "content": "Hello, Claude"}],
)
```

The outgoing request reaches `logging_middleware` before the two additions, so the logger wraps them and sees the response after they do.